A backend engineer has just been asked to help out on an open codebase that saves its results in several places, and before reading the files one by one she wants a guide to which storage systems are involved. She works with Claude and looks for something in the Claude marketplace that covers this part of the project.

The plugin that fits is Pyvar Arch Storage. Its listing describes it as covering the pyvar storage architecture in three parts: a Redis cache, PostgreSQL accessed through SQLAlchemy, and an S3/MinIO object store holding Parquet files. The listing summarizes this as "Arch: Redis cache, PostgreSQL/SQLAlchemy, S3/MinIO Parquet object store". To use it, she selects Add to Claude on the plugin's marketplace page.